claude.ai Research runs always contribute to the no-value rows in a report on chat and session tags. In Claude Platform's Usage and Cost Analytics API (beta header `analytics-usage-cost-2026-08-24`), part of each run's cost is reported with a `null` `tags.claude_apps` value. The chat's tag makes no difference: a Research run in a tagged chat still sends part of its cost to a `null` row. These rows are expected.